# Launch checklist for a coordinator and its roster

Work through these items before running a multiagent Claude Managed Agents session, in which a coordinator agent delegates to roster agents that use `web_search` or `web_fetch` from `agent_toolset_20260401`.

- [ ] **Remove names the API refuses.** `allowed_domains` and `blocked_domains` reject IP addresses however written, `localhost`, one-label names like `intranet`, bare TLDs and registry suffixes like `com` or `co.uk`, and hosts ending in `.localhost`, `.local`, `.internal`, `.localdomain` or `.invalid`. Convert non-ASCII domains to `xn--` Punycode.
- [ ] **Trace each call path.** A roster agent's thread is subject to that agent's lists, every caller's lists and the coordinator's current lists together. Reachable hosts are the intersection of the allow-lists minus the union of the block-lists, so nothing lower in the chain can widen access.
- [ ] **Make the coordinator's allow-list wide enough.** Every roster allow-list should fit inside it. With no overlap, the tool is still offered yet all calls end in `url_not_allowed`, a condition the tool description conveys to the model.
- [ ] **Finalize roster lists before creating the session.** They are fixed as defined at session create. Updating an idle session's tools alters only the coordinator's lists, which then bind every thread from its next turn.
- [ ] **Prepare the recovery path.** If a web tool setting turns invalid and the session goes `idle` with `session.error`, correct it with a session tools update, apply the correction to the agent so new sessions inherit it, and send another `user.message`.